After trying three ways to keep chats short, the developer of a genealogy research assistant on Claude Fable 5.1 finds that earlier reasoning fails to verify under all of them. Preserved thinking on the Claude API runs a prefix check: a replayed `thinking` block verifies only if the conversation before it is unchanged. Each client-side shrinking method has its own break name.

- Dropping the oldest turns whole is `rolling_truncation`, kind `blocks_removed`.
- Removing a run of older turns while keeping the first message and the newest turns is `tail_kept`, kind `blocks_removed`.
- Replacing older turns in place with a shorter summary, tail intact, is `compaction_summary`, kind `blocks_replaced`.

The `prefix_diff.py` script, which compares requests, prints one line for each, in the same order:

```
messages[0..k] removed
messages[i..j] removed
messages[i..j] replaced by 1 message(s)
```

For the second line, `messages[0]` remains intact.